A web search was requested, yet no search results came back: in the Claude Messages API this is expected when Claude directly asked for a client tool in the same group of parallel tool calls. A client tool, such as a `run_command` tool, is run by your code, while web search is a server tool that the API runs. To let your side go first, the API leaves the server tool unrun and returns the response with `stop_reason: "tool_use"`.